Hearing that Claude Haiku 5.5 splits text into tokens differently from Claude Haiku 4.5, the developer of a parcel-tracking email parser blocks out a week to rewrite the code that builds requests and reads replies.

The tokenizer gives no reason for that rewrite. The shape of Claude API requests and responses doesn't depend on it, so the newer tokenizer in Claude Haiku 5.5 leaves the structure alone. What moves are token quantities: the same text counts as approximately 30 percent more tokens, depending on content.

Other Claude Haiku 5.5 changes, unrelated to the tokenizer, can touch the parser's code. Adaptive thinking is on by default, so a response can start with `thinking` blocks, and the parser should select content blocks by `type`, not by position. Sampling parameters can return an error, so it should omit `temperature`, `top_p` and `top_k`.